A manufacturing company's help desk keeps getting tickets saying that a connector tool works for a colleague but not for the person writing. The developer of the support console wants agents to see each connector's state and what different roles may do with it.

The Admin API's Connectors API, in beta for Claude Enterprise and unavailable with HIPAA readiness enabled, returns both:

```text
GET /v1/organizations/connectors
GET /v1/organizations/connectors/{connector_id}
GET /v1/organizations/connectors/{connector_id}/rbac_roles
```

The first two return the organization's connectors, including any that Anthropic added. Each shows whether it's on, which tools it restricts, and who added it. The `rbac_roles` path (RBAC is role-based access control) returns what each custom role allows on that one connector. `{connector_id}` is the connector's `id`.

While the Compliance API is on, a Compliance Access Key with `read:compliance_org_data` can make these calls, sending `anthropic-beta: ce-connectors-2026-09-16`.